**Recognizing a successful RBAC Group deletion**

Status 200 together with a body whose `type` reads `"rbac_group_deleted"` shows that the Claude API deleted an RBAC Group. The body also echoes the group's ID twice, in `rbac_group_id` and in the deprecated `id`, as in this example:

```json
{"id": "rbac_group_012rppKaSVsmTo6NqRDXQXNF", "rbac_group_id": "rbac_group_012rppKaSVsmTo6NqRDXQXNF", "type": "rbac_group_deleted"}
```

This response is the `DeletedRBACGroup` object, returned by Delete RBAC Group, an endpoint that only Claude Enterprise organizations can call.